**Q: So Claude pulled a batch of similar deals from our CRM, and one of them is practically a twin of mine. The summary is nice, but I'd love the whole story on that one. Do I have to go open it in the CRM myself?**

You can stay in the conversation. Name the deal and ask Claude to pull its full details from the connected CRM: all the notes, the timeline of activities, the people involved, how it moved through the stages and the final contract terms. For instance:

```
Meridian Health is the closest match to my deal. Get everything on it from
my CRM: notes, activity timeline, who was involved, stage progression and
final contract terms.
```